**Selecting prompt text before operating on it in Claude Code**

Selecting text first and then applying an operator to it is done in Claude Code's vim editing through visual mode. Whole lines are selected by pressing `V`, and individual characters by pressing `v`; motion keys such as `w` or `j` grow the selection, and an operator applies straight to it. Switching between the two kinds of selection, or leaving visual mode, also uses `v` and `V`. A block-wise selection is unavailable, since the `Ctrl+V` form of visual mode is not supported.